Cooks at a restaurant group keep attaching last season's menus to their Claude chats and getting plans built on dishes that were retired. A developer wants the company's screening server to refuse those uploads and asks what a refusal actually does.

In Inference hooks, which only Claude Enterprise organizations have, turning on file checks makes Anthropic send the server a file frame. The reply is the usual HTTP 200 verdict body. `allow` lets the file proceed, and `deny` refuses that upload, so Anthropic neither stores the file nor passes that copy to Claude.

```json
{
  "action": "deny",
  "deny_reason": "This menu is out of date."
}
```

Two limits matter. A deny might not stop text that the app reads itself and sends along with the message, so a menu's contents could still get through that way. And on file frames, `deny_reason` might not reach the member.